# Worked Example: Four Decisions Before a Claude Desktop on 3P Pilot

An IT group on Claude Enterprise plans a pilot of Claude Desktop on 3P, where the desktop app routes inference through a third-party provider. Four decisions affect a pilot most, so the group takes those first.

**1. Provider.** The candidates are Amazon Bedrock, Google Cloud's Agent Platform, Microsoft Foundry, and an LLM gateway of their own. They weigh existing cloud agreements and identity setup, who processes conversation data, native web search, data residency options, and public sector needs. Their agreement and identities are on AWS, so Bedrock wins. One consequence follows: Google Cloud and Foundry support native search (Google Cloud only after it is allowed, since an organization policy turns it off by default), but Bedrock does not. The group adds a search provider, opens its host in the firewall and proxy, and schedules pre-rollout tests on every operating system and on office and home networks.

**2. Configuration delivery.** They choose the Enterprise Admin Console over an MDM profile or a bootstrap server.

**3. Authentication.** The options are per-user sign-in inside the app, a credential helper, their own authenticating proxy or gateway, or a shared key. Shared keys (bearer token, service account key, API key) suit a proof of concept with a single team and give users no individual identity at the provider. The console offers no static keys or bearer tokens anyway, so they pick per-user sign-in.

**4. Import.** They can leave import open or set `allowedOrganizationUuids` to their organization's ID. They set it, knowing it requires Claude Desktop 2.26454.0 or later, refuses personal accounts, and turns off import from files and earlier local sessions.